# Pull request: replace thinking budgets with effort for Claude Opus 5.6

**Summary.** This change moves the ticket-analysis service to `claude-opus-5-6` and deletes the helper that calculated `budget_tokens`.

**Why the helper goes.** Setting `budget_tokens` by hand is extended thinking, the manual mode on earlier Claude models. Claude Opus 5.6 uses adaptive thinking instead. The model itself judges how much to think, thinking is always on, and the control left to us is the effort parameter, which steers its depth.

**How the change was prepared.** A read-only pass came first, so reviewers could see the impact before any edit:

```text
/claude-api list what breaks moving to claude-opus-5-6. Don’t edit code.
```

The migration followed:

```text
/claude-api migrate this project to claude-opus-5-6
```

Prompts are untouched here. A follow-up will use this command, which limits the fixes to behavior that we confirm:

```text
/claude-api update this project’s prompts for claude-opus-5-6. Only fix behavior that I confirm.
```

**Effort.** The requests don't set it yet, so on the Claude API they run at the Claude Opus 5.6 default, `medium`.

**Note for reviewers about the model switch.** Our config allows swapping models, and the thinking behavior differs slightly among them:

- Claude Sonnet 5.6 matches Opus 5.6, with adaptive thinking always on and a `medium` default.
- Claude Fable 5.2 is also always on, but an unset effort means `high`.
- Claude Haiku 5.5 defaults to `medium` and uses adaptive thinking, without the always-on designation.

A model that is listed with no default effort value doesn't support the parameter at all, so check for that before pointing the switch at one.